To learn who changed a memory in a Claude Managed Agents memory store (public beta), look at the snapshot, or memory version, that the change produced. It identifies the responsible actor with one of three types, `session_actor`, `api_actor`, or `user_actor`, inside an object named `created_by`. The later scrubbing of a snapshot's content is attributed too: when and by whom are stored as `redacted_at` and `redacted_by` after redaction. In the Python SDK:

```python
version = client.beta.memory_stores.memory_versions.retrieve(
    version_id, memory_store_id=store.id
)
print(version.created_by)
```